A team that runs its MCP tunnel in Claude Enterprise behind a forward proxy, with custom images that carry the proxy's CA certificate, has one extra job ahead of each upgrade. It rebuilds those images on the release that it's moving to, then pins the new digests. The reason is that an upgrade doesn't replace digests that were pinned earlier. The procedure to rerun is "Add the forward proxy's CA to the images," and only its five steps need repeating.